**Worked example: drawing boxes around faces in the Zoom Video SDK for Web**

Suppose an application built on the Zoom Video SDK for Web should send video with a green rectangle around each detected face. The frames have to be changed before they are sent, and the SDK's `VideoProcessor` class exists for that job: it intercepts and modifies video frames before transmission, for purposes such as custom overlays, effects and face detection. The Video SDK Web reference in the partner-built Zoom plugin for Claude (anthropics/knowledge-work-plugins) solves the problem by pairing the class with the face-api.js library.

```javascript
// video-processor-worker.js
import * as faceapi from 'face-api.js';

class FaceDetectionProcessor extends VideoProcessor {
  async processFrame(input, output) {
    const ctx = output.getContext('2d');
    ctx.drawImage(input, 0, 0);

    const detections = await faceapi.detectAllFaces(input);

    detections.forEach(detection => {
      const box = detection.box;
      ctx.strokeStyle = '#00ff00';
      ctx.lineWidth = 2;
      ctx.strokeRect(box.x, box.y, box.width, box.height);
    });

    return true;
  }
}
```

The solution follows the reference's four steps for any processor:

1. Create a video processor worker. Here it is the file `video-processor-worker.js`.
2. Extend the class. `FaceDetectionProcessor` extends `VideoProcessor`.
3. Implement `processFrame()` to modify each frame. This version is declared `async`, and it awaits `faceapi.detectAllFaces(input)`.
4. Output to an `OffscreenCanvas`. All drawing goes through the 2D context obtained from `output`.

For each frame, the method first draws the original image and then detects the faces in the input. Every detection carries a `box` with `x`, `y`, `width` and `height`, which `ctx.strokeRect` outlines with a 2-wide line in `#00ff00`. The method finishes by returning `true`.